**Q: Python requirements for the clinical-trial-protocol-skill?**

There are two packages. The clinical-trial-protocol-skill in Anthropic's anthropics/life-sciences repository needs scipy >= 1.11.0 for statistical calculations and numpy >= 1.24.0 for numerical operations. Both are installed with one command:

```bash
pip install -r requirements.txt
```

The skill's SKILL.md lists these Python dependencies as required for Step 2, the Protocol Foundation step that generates protocol sections 1-6. Their purpose is statistical sample size calculation for clinical protocols. The skill ships a utility script for statistical power analysis, `scripts/sample_size_calculator.py`, along with unit tests in `scripts/test_sample_size_calculator.py`.